# How to add a connector to Claude Tag

A connector is a credential that Claude holds for one of your tools and uses from Slack channels. You need the **Owner** role or the **Claude Tag Admin** permission, and the **Enable Claude Tag in Slack** switch must be on for **Claude's access** to appear.

Before you start, know the default: the first credential you add for a service this way is live in every workspace and channel the moment you save it. When the service, or a custom connector's host, is already on the tab, the new credential begins switched off everywhere.

1. Open **Organization settings > Claude Tag** (claude.ai/admin-settings/claude-tag). Under **Claude's access**, select **Claude's connectors** and click **Add**.
2. In **Add a connector**, search for the service and select it. **Connected** marks a service Claude already has a credential for. For an unlisted service, choose **Custom connector** at the bottom. GitHub has its own setup instructions.
3. If the service offers a sign-in as well as a key, as Amplitude does, **How Claude authenticates** appears. Keep **Paste an API key** or pick the sign-in option, such as **Sign in to Amplitude as Claude**, then click **Continue to** *service*.
4. Enter the dedicated account's credential, review **Allowed websites** on the **Advanced** tab, and click **Connect**. On the sign-in route, click the sign-in button, such as **Sign in with Amplitude**, and use an account made for Claude.

The connector's page opens after you click **Connect**. In the **Access from** table, read the line under the credential's name. **On for all of Slack.** means it applies everywhere. **Not assigned yet. Choose where Claude can use it.** means you still have to pick its places under **Assign access**.